Two teams at an online pharmacy each wrote instructions for their own specialist agent, and Tomás now has to turn them into one. One set says to ask the router for an order lookup first, and in one place the two sets disagree outright.

Anthropic's single-agent-loop-kit covers this in its step for merging two subagents. Start by reading both prompts and tool lists side by side. Then write one prompt that keeps the procedure and domain knowledge from both. Delete the instructions the agents had about each other, such as "you need a tracking id, ask the router to call orders first", because one agent now does both jobs. For the disagreement, Tomás should not pick a side silently. The kit says to list the conflict in `PLAN.md` for the owners.